**Responses die halfway during long thinking pauses behind our gateway. Are `ping` events relevant?**

We strip SSE pings because they seemed like noise. Now Claude Code sometimes aborts mid-response.

The pings matter. Claude Code gives up on a streaming response when it has received no bytes for longer than its streaming idle timeout. In a long thinking pause, the `ping` events in the upstream's server-sent events (SSE) stream may be the only bytes flowing. An LLM gateway that removes them, or holds them in a buffer, can trigger the timeout partway through a response. Forward them as they arrive.

Translating gateways face the same silence when the upstream has no pings, as with Amazon Bedrock's binary event stream. In that case the gateway needs to emit `ping` events of its own.